An interface can be minimal and still complete, adding the least possible overhead so that the model's capabilities come through. Anthropic's Claude Agent SDK cookbook README uses the term "bare metal" harness for such an interface to Claude's raw agentic power. In the README's judgment, the product that comes closest to being that harness is Claude Code.